`TMPDIR` is the temporary folder of Claude Code's self-hosted Agent Proxy, `/tmp` by default. When the proxy has a request hook, the `request` executable that can block or answer requests, request bodies and the hook's output pass through files in this folder. Put it on a disk you trust. It needs room for `SELF_HOSTED_AGENT_PROXY_HOOK_MAX_PROCESSES` bodies at the hook's body limit, plus the hook's output.